**If I write "always format the file after editing" in my Claude Code output style, that guarantees it happens, doesn't it?**

No. An output style gives Claude instructions about role, tone, and response format, and nothing enforces those instructions. It can't promise that something always happens or never happens.

For anything that must occur every single time, use a hook. Claude Code itself runs a hook at a lifecycle event, which means the action doesn't hinge on Claude following an instruction. Formatting after each edit is a typical case for a hook, and so is blocking a command. Keep the output style for how Claude's responses read, and move the no-exceptions formatting rule into a hook.